**`InvalidParamsError` in MCP 2026-07-28**

`InvalidParamsError` is a JSON-RPC error with the code `-32602` that indicates the method parameters are invalid or malformed. The Model Context Protocol (MCP), version 2026-07-28, returns it in various contexts when request parameters fail validation. It inherits `message` and the optional `data` from the `Error` interface and overrides `code`.

```typescript
interface InvalidParamsError {
  message: string;
  data?: unknown;
  code: -32602;
}
```